**Choosing between a hand-written loop and the SDK tool runner for slow tools**

Picture an agent on the Claude API with one tool that builds a large report and several quick lookup tools. If the SDK's beta tool runner drives the conversation, Claude pauses at the report call until its result comes back, because waiting on every tool is how the runner works. The capability that would let Claude keep going in the meantime is called async tools, and it belongs to the Messages API. Since the tool runner can't use it, the developer must write the request, tool execution and tool result loop by hand.